# Before and after: adding a second, larger MCP server

A support assistant on `claude-opus-5-6` uses the MCP connector, the beta feature that gives the Claude Messages API direct access to remote Model Context Protocol servers.

**Before**, the request had a single server:

```json
"tools": [
  {"type": "mcp_toolset", "mcp_server_name": "mcp-server-1"}
]
```

**After**, it has two definitions and two MCPToolsets (`mcp_toolset` entries), one for each server:

```json
"mcp_servers": [
  {"type": "url", "url": "https://mcp.example1.com/sse",
   "name": "mcp-server-1", "authorization_token": "TOKEN1"},
  {"type": "url", "url": "https://mcp.example2.com/sse",
   "name": "mcp-server-2", "authorization_token": "TOKEN2"}
],
"tools": [
  {"type": "mcp_toolset", "mcp_server_name": "mcp-server-1"},
  {"type": "mcp_toolset", "mcp_server_name": "mcp-server-2",
   "default_config": {"defer_loading": true}}
]
```

**What changed structurally.** Each server carries its own `url` and `authorization_token`, and each has a corresponding toolset that names it.

**What changed in scale.** The two servers together expose dozens of tools. At that size, `defer_loading` combined with the Tool search tool is worth considering, since each query then surfaces just the tools relevant to it. The JSON shows only the toolset setting, and the Tool search tool is added separately.

**What changed for accuracy.** Faced with many tools, Claude picks from their names and descriptions. The team asked the second server's owners to sharpen vague descriptions, because specific, clear ones improve selection.

**What could change for images.** The first server draws charts, received under `mcp-client-2026-11-21`. Images can be left out if a request includes a tool or MCP server that the API recognizes as a health or finance service, so the new server deserves a look. The same can happen when tool result clearing is on, or when the image is returned after a fallback model has taken over.